Where do the environment ID and environment key go when Claude Managed Agents (beta) sessions run on your Kubernetes cluster? They go into a Secret in your own namespace, created before installation. The same namespace must carry the labels of the Restricted Pod Security Standard and hold the TLS certificate used by the dispatcher, which gives each session its pod. These three items are the namespace-level prerequisites of the `cma-sandboxes` Helm chart.